**We've got evals, but I'm not sure they'd catch what goes wrong when subagents are merged or folded. Does Anthropic's single-agent-loop-kit give me a way to check that?**

It does, through the "break map" in the Evals section of the kit's `skill/templates/PLAN.md` template. The break map is a table recording which eval tasks would notice each kind of break. Seven kinds are listed as rows: dropped handoff, lost rule, shortcut, wrong pick, unwanted write, lost thread and unhappy path. The columns are:

```
| What could break | Tasks that would notice | Gap, and the task to add |
```

When no task would notice a break, the entry is "none", and the template treats "none" as a gap to raise. The last column holds that gap and the task to add.